Every quarter end, Marcus, the lone marketer at a furniture retailer, spends an afternoon copying search, social and email exports into one master sheet before he can even start thinking about what the numbers mean. Pulling multi-channel campaign data into a single view by hand takes hours.

Claude removes that separate step, because it does the consolidation and the analysis together. Marcus can upload the exports from each channel to a Claude chat and ask for an analysis directly. Claude processes the several data sources, looks for patterns across channels, points out where spend could be moved, and delivers recommendations he can act on. His afternoon goes to deciding on the budget, and the merging of files happens as part of Claude's analysis.